Boundary reports from a land surveying firm's Claude tool keep scoring poorly, with parcel details missing run after run. A second procedure, for converting legacy field notes, has already been revised several times and still fails.

Both procedures are Agent Skills (directories containing `SKILL.md` and any bundled files), and their evaluation results point to different decisions.

The boundary-report Skill shows consistently low output quality, the dimension that asks whether results are correct and useful. That calls for rewriting its instructions or adding validation steps. The developer adds a step that checks each required parcel field before the report is finished.

The field-note Skill shows persistent failures across updates. That signal means the Skill should be deprecated, so the developer retires it instead of scheduling another rewrite.